**Q: I'm rolling out Claude for Outlook to my department. What habits should I ask for?**

Four practices cover safe and effective use of the Claude for Outlook add-in:

1. Review drafted replies and invites before sending, paying particular attention to recipient lists.
2. For high-stakes conversations, verify thread summaries against the original emails. Summaries come with per-email citations, so users can compare a listed decision or open item with the message it cites.
3. Apply appropriate Microsoft 365 permissions and Conditional Access policies for the add-in.
4. Maintain human oversight for anything that leaves your organization.

The first matters because Claude for Outlook does not check or hold a message when a user selects Send.